**Blocking settings inherited from the AWS Organization**

After an acquisition, a language-learning app's AWS account moved under its new owner's AWS Organization. The developers worry that an enrollment made higher up could change how their Claude traffic on Amazon Bedrock behaves. They offer Enterprise Frontier Safeguards (EFS), which keeps retained prompts and responses in customer-controlled storage, to corporate clients one project at a time.

An EFS platform prevents the inheritance by opting the account out of both EFS and Enterprise Data Controls:

```bash
aws bedrock put-trusted-access-program-account-enrollment \
  --program-identifier anthropic-efs \
  --opt-in disabled \
  --region us-east-1

aws bedrock put-trusted-access-program-account-enrollment \
  --program-identifier anthropic-edc \
  --opt-in disabled \
  --region us-east-1
```

These commands could also end zero data retention, so the account used for them should not be one that has it, nor one with EFS for the platform's own traffic.